# Questions from a new administrator of Claude Code self-hosted environments

**Do we need this feature at all?**
Probably only if your network, tooling, or compliance requirements call for running Claude Code cloud sessions on infrastructure you control. Most teams do better with Anthropic-hosted environments, which leave nothing to run or maintain. Self-hosting, in public beta on Team and Enterprise plans and off by default, makes your team responsible for building and maintaining the runner image, operating the fleet, and controlling its network.

**What do I manage in claude.ai, and what do I manage myself?**
Environments live on the **Cloud environments** page in claude.ai admin settings. An environment is a named group of runners. The runners, which are the processes that execute sessions, are started and managed on your own infrastructure.

**Can I send a session to one specific runner?**
No. Routing targets an environment rather than an individual runner.

**I can't find anything called "environment secret" in the admin UI. Where is it?**
The UI calls it the **environment key**. It appears a single time, at environment creation, so capture it then.

**Does each runner get its own secret?**
No. The environment secret is one shared credential, and runners use it to authenticate and register with the environment.

**Our metrics mention `pool_id`. What is a pool?**
It is the environment under another name. API fields, token claims, and metric names use `pool` for the environment and `pool_id` for the environment ID. The `pool` flag names are deprecated.